The severity example text in the NIH/FDA protocol template of the clinical-trial-protocol skill (Anthropic's anthropics/healthcare repository) offers a three-level scale for adverse events not included in the protocol-defined grading system. Mild events require minimal or no treatment and do not interfere with the participant's daily activities. Moderate events bring a low level of inconvenience or concern with the therapeutic measures and may cause some interference with functioning. Severe events interrupt usual daily activity, may require systemic drug therapy or other treatment, and are usually potentially life-threatening or incapacitating. The text is a guide to be customized as needed.